A nurse reviewer reading a referral asks where the tool learned that a diagnosis code is valid, whether a service counts as medically necessary, and what kind of provider submitted the bill.

The fraud-detection skill in Anthropic's anthropics/healthcare repository uses three enrichment sources, one for each of those questions. ICD-10-CM supplies code validity and description, and it comes from NLM Clinical Tables. CMS Coverage (LCD/NCD) is a medical-necessity policy index; it is cached and feeds the adjudication of detector D4, one of the four detectors (D2, D4, D7, D13) whose findings require judgment. The NPI Registry supplies provider taxonomy and status.

The skill's deterministic pipeline reads this enrichment from local cached files, fetched by `scripts/fetch-enrichment.js` and loaded by `scripts/enrichment.js`, rather than from the plugin's bundled MCP servers.